Hobbyist programmer Wen pays for a Pro plan and maintains an open-source birdwatching app in the evenings. She would like Claude Code to do recurring upkeep in the cloud, but she assumed that automation of this kind was limited to company accounts.

Her plan qualifies. Cloud scheduled tasks in Claude Code, which are saved configurations of a prompt, repositories, and connectors that run automatically, are available on Pro, Max, Ultra, Team, and Enterprise plans. Wen has two ways to create and manage them. In a browser she can open claude.ai/code/routines, whose address carries the feature's earlier name, routines. In the Claude Code CLI she can type:

```
/schedule
```

The feature is in research preview, so its behavior, limits, and API surface may change.